With zero data retention, or another restricted compliance configuration, a Claude organization can't replace a Claude Tag Bundle's repositories or plugins through the API, even to shorten the list. Adding requests and remove-only requests are refused alike, as every Bundle `POST` is. The response from the Claude Tag API, a beta limited to Claude Enterprise organizations, is `403` with `compliance_configuration_restricted`.